Floor plans reach an architecture firm's review tool in two ways: small drawings travel inside the request to the Claude API, and large sets are uploaded first. The firm manages its own encryption key, and the tool's developer is about to force every drawing through the upload path, guessing that only uploads get that key.

That rewrite is unnecessary. Customer-managed encryption keys (CMEK) on Claude Platform encrypt files and attachments by either route, whether they are sent inline with a request or uploaded with the Files API. The key also encrypts message content, along with MCP and tool configuration, so the reviewers' prompts and the tool setup fall under it too.

All of this describes Claude Platform. If the firm also uses Claude Enterprise, it needs to look up that product's CMEK coverage, which is documented separately.